A platform engineer named Tomás writes a Claude Code mod, an extension that registers plugin hooks, to watch permission checks. He has two questions for every check: is it coming from the main conversation or from a helper agent, and what approval does his organization demand for this tool?

Both answers arrived in Claude Code 2.1.290. The `tool.check` event of plugin hooks gained `agentId`, which lets a hook tell a subagent's permission check from the main session's. The same release added `ceiling` to the question and the verdict that a mod's `tool.check` hook reads; it names the approval an organization requires for a tool. Tomás has his hook look at `agentId` to see whose check it is, and at `ceiling` to learn the required approval.